**Q: I found a skill called `zoom-mcp` in the Zoom plugin in anthropics/knowledge-work-plugins. Do I run it as a slash command like `/start`?**

No. The `zoom-mcp` skill in the partner-built Zoom plugin is marked `user-invocable: false`, so it is not one of the workflows you call directly. It is meant to be reached after `design-mcp-workflow` or `setup-zoom-mcp`, which the skill says to prefer first.

Once a conversation has been routed there, `zoom-mcp` supplies guidance for the plugin's bundled Zoom MCP (Model Context Protocol) connectors. It applies when you are planning or troubleshooting tool-based access to meetings, recordings, meeting assets or transcripts, and it covers tool-surface details, what authentication the connectors expect, and constraints specific to MCP.